An operations manager at a startup is often asked about the company's compliance status and would like to get at that data by asking in ordinary words. Vanta's entry in Powered by Claude, Anthropic's curated directory of businesses that use Claude, describes this capability. Vanta integrates with Claude to provide a natural language interface for compliance data. The connection is made via the Model Context Protocol, often shortened to MCP, which is the link between Vanta and Claude in this integration. For the manager, a natural language interface means phrasing questions in everyday language, and the listing says users can query audits, controls, and evidence directly. The directory places Vanta in the Cybersecurity category.